Two requests reach Callum, a full-stack developer, on the same morning. A new pricing service has to go live from its repository, and a fix already checked in staging has to reach three production clusters. He wonders whether these count as one job.

In the Ankra plugin for Claude they are two separate slash commands:

```
/ankra-ship-service
/ankra-promote
```

`/ankra-ship-service` ships the code in the current repository to a live, verified deployment on Ankra Pipelines and wires day 2. It starts from code, so it suits the pricing service.

`/ankra-promote` promotes a verified change from dev or staging to production across one or many clusters. It starts from a change that has already been verified, so it suits the staging fix, and it can span all three production clusters.